**Q: Some of our developers use Claude Code on our Enterprise plan, and others go through the Console API or a third-party integration. Will the shipped-code numbers include everybody?**

They won't. The numbers you mean are contribution metrics, which show pull requests and lines of code shipped with Claude Code assistance. The feature is in public beta and is available on Claude for Teams and Claude for Enterprise plans. Usage that goes through the Claude Console API or through third-party integrations is not included, so that work is missing from the totals at claude.ai/analytics/claude-code. API customers on the Claude Console have a separate Claude Code dashboard at platform.claude.com/claude-code, with usage metrics, spend tracking and team insights.